A computational biologist at a drug discovery company keeps a spreadsheet of notes on stained tissue slides and wishes she could simply ask questions of them in plain language, the way she asks Claude about papers. For public tumor slides, the Owkin connector in Claude is built for this. It gives Claude access to Pathology Explorer, an Owkin AI agent that turns H&E pathology slides from the TCGA database into granular insights that can be queried. The agent serves drug discovery and development as well as clinical research, and it is for Research Use Only. The integration depends on Claude's ability to use remote connectors. As an individual user, she needs an account on Owkin's platform, and she connects Owkin under Settings > Connectors before putting her questions to Claude.